A help desk assistant for a software company has just answered a customer through a backup model, and the customer is typing a follow-up. The developer needs to keep the conversation going without losing that answer.

The assistant uses message threads on the Claude API (beta, header `message-threads-2026-08-12`) with server-side fallback. A thread stores the conversation for one model, so a turn from a fallback model, marked by a `fallback_message` entry in `usage.iterations`, isn't stored.

Build a new request with `"thread": {"type": "create"}`, `system`, `tools` and the full conversation. Include the fallback model's response and the customer's follow-up, and keep the `server-side-fallback-2026-07-01` beta header.

Then inspect the new response in the same way: first `stop_reason` for `"refusal"` or `"schema_enforcement_failed"`, then `usage.iterations`. Once a response passes the stop reason check and has no `fallback_message` entry, continue the new thread from its `id`.